Priya builds a spreadsheet of Claude spending for every pairing of product and model at her logistics company. Reports from other tools have shown her only the ten biggest items, so she worries the small pairings will vanish.

The Claude API's beta Get Cost By Dimension endpoint doesn't cap results at a top set. It returns one row per combination of the requested `group_by[]` dimensions that has cost in the range, and every combination is returned across pages.

```
GET /v1/organizations/analytics/cost?starting_at=2026-05-01T00:00:00Z&group_by[]=product&group_by[]=model
```

Setting `time_bucket_width` splits those rows further, one per time bucket. Rows are ranked by spend or ordered by time bucket. Priya has to fetch all the pages to see every pairing. For a single grand total, she sends neither `group_by[]` nor `time_bucket_width` and gets one row aggregating the whole range.